**A teammate wants to look at our batches and files in Claude Models on Google Cloud (Anthropic managed), but I'd rather she couldn't change anything. Is there a role for that?**

Grant her `roles/claude.viewer`, shown as Claude Viewer, on the Google Cloud project. It is the read-only one of the three predefined IAM roles. It carries every `get` and `list` permission on workspace resources, meaning the things that belong to a workspace, such as files, skills, batches and Claude Managed Agents sessions. She can fetch and list those resources but not create or modify them. Sending messages and counting tokens belong to `roles/claude.user`, so she would need that role later if she starts calling models herself.